**Q: I'm curious about Claude Code channels but don't feel like creating a Discord or Telegram bot just to see how they behave. Is there a sandbox of some kind?**

Try fakechat, an officially supported demo channel. A channel is an MCP server that pushes events into your running Claude Code session, and fakechat's version is a chat UI that runs on localhost. It has nothing to authenticate and no external service to configure.

After you install and enable the plugin, anything you type in the browser arrives in your Claude Code session, and Claude's reply shows up back in the browser. That gives you the full two-way loop before you move on to Telegram, Discord, or iMessage. Channels are in research preview, and the demo needs Bun plus Claude Code authenticated with a claude.ai account or a Claude Console API key.